`group_by[]=claude_project_id` makes a report from the Usage and Cost Analytics API return one row for each project. Its filtering counterpart, `claude_project_ids[]`, limits the report to the projects named in the request:

```text
group_by[]=claude_project_id
claude_project_ids[]=claude_proj_...
```

The ID for the filter can be read from the `claude_project_id` field of a report row. An upgraded project has several IDs, and each one needs its own filter entry. Both forms belong to the beta project reporting feature (header `analytics-usage-cost-2026-08-24`).